Each of Beatrix's four accountants lays out entries differently, and as the reviewer at a property management firm she loses time hunting for the account code or the reasoning. She wants one layout.

The journal-entry skill in Anthropic's finance plugin tells Claude to present every entry in a standard format. A header gives the type, period, preparer and period end date. A table with a total row follows, then supporting detail and a yes/no reversal line that gives the date if the entry reverses:

```
Journal Entry: [Type] — [Period]
Prepared by: [User]
Date: [Period end date]

| Line | Account Code | Account Name | Debit | Credit | Department | Memo |
|---|---|---|---|---|---|---|
| 1 | XXXX | [Name] | X,XXX | | [Dept] | [Detail] |
| 2 | XXXX | [Name] | | X,XXX | [Dept] | [Detail] |
| | | **Total** | X,XXX | X,XXX | | |

Supporting Detail:
- [Calculation basis and assumptions]
- [Reference to supporting schedule or documentation]

Reversal: [Yes/No — if yes, specify reversal date]
```

Beatrix would always find the calculation basis and assumptions directly under the table.